**The approval that arrived after the run ended**

A person takes a long time to approve a tool, and the dynamic workflow run ends in the meantime. In Claude Managed Agents (beta) the confirmation still gets a 200, but that is no evidence of execution. A late tool result may fare worse and be refused with a 400. The same applies when the run merely finished with the calling thread. An interrupt alone might leave the call waiting for your answer. In the two other cases the server writes no result, and the call is void.